# The life of one streamed response on Claude Opus 5.6

Follow a single Claude API request to Claude Opus 5.6 from start to finish. It streams, and it sets `display: "summarized"`, which asks for a summary of the reasoning in each `thinking` block. Claude Sonnet 5.6 goes through the same stages.

**The block opens.** A `content_block_start` event announces a `thinking` block whose `thinking` string is empty.

**Claude reasons.** No summary text arrives in this stage, and no request setting changes that on these two models. The connection isn't idle, though. The API sends events without text, such as empty `thinking_delta` events, to hold the stream open. A client or proxy that waits for text and gives up should restart its timer on every event or use a longer timeout.

**The summary lands.** Once the reasoning in the block ends, `thinking_delta` events deliver the summary. One `signature_delta` follows, and the block closes.

**The answer streams.** The delay belongs to the summary. Everything else in the response streams as usual, and that includes progress updates, which occupy thinking blocks of their own.

For a user, the second stage is the one that can look empty. An app has two ways to fill it, and each answers a different question:

- *What is Claude working on?* Request thinking titles with `display: "titles"` in place of summaries. Each `thinking_delta` event that has text then carries one title.
- *How much has Claude thought so far?* Stream an estimated token count, a beta feature that the `thinking-token-count-2026-05-13` beta header enables.